"Where's the rest of the document?" asks a developer at a nonprofit grant-writing shop. She is exporting a Cowork session in which Claude used a connector to fetch a long funding guideline, and the result in her export is just a path and a few opening lines.

This is how the Compliance API, for Claude Enterprise organizations, represents connector text that was kept in a file during a local session. The text is not returned with the connector call. If the call's input was held in a file, its `input` shows only a reference to that file. If the result was saved to a file, the transcript shows the file's path and a short preview.

Her exporter should label such entries as file references and avoid presenting the preview as the complete guideline.